**Which email domain is allowed on a new Claude Team or Enterprise organization?**

*I just created our Claude Team plan with my work email. I never picked a domain for my teammates. Which addresses are allowed?*

The allowed email domain is the one you used to create the organization. On Claude Team and Enterprise plans, the domain of the creating account's email becomes the allowed domain for team members. If you signed up as you@example.com, then example.com is the allowed domain.

That first domain isn't necessarily the only one you can have. After the account is created, Owners can add more allowed domains, provided the organization is not using domain capture.